**I pass an enum case to `with()` in PHP and get something else back. Should I stop passing enums?**

Since moving to v1 of the Claude PHP SDK, which uses API version `2026-10-21`, the property below doesn't hold my enum case anymore:

```php
$tool = CodeExecutionTool20250825::with(allowedCallers: [AllowedCaller::DIRECT]);
```

**Answer:** Keep passing them if you like. `with()` and setters such as `withAllowedCallers()` accept either an enum case or its value, as they did before. What changed is the thing that gets stored. Earlier versions held on to the case exactly as you passed it, while v1 keeps the case's value, which matches what the property types already declare. Here `$tool->allowedCallers` contains `AllowedCaller::DIRECT->value`.